**Q:** I'm new to Claude Code's sandbox. Is there somewhere I can look up which paths Claude's shell commands may fail to write to in my current session?

**A:** Yes. Run this command in Claude Code:

```
/sandbox
```

Then open the **Config** tab and check the **Writes denied** row, which shows more paths for your session. This helps because Bash sandboxing, the feature in which your operating system limits where Claude's shell commands can write, can make writes to some configuration files fail even inside your working directories. Examples include `.mcp.json`, `.git/config`, `.git/hooks`, `.vscode`, and `.claude` settings files. Edit configuration files like those yourself, outside Claude Code.